**How exactly do I name a tool inside a web fetch `url_sources` filter? Plain strings?**

Use objects, not strings. On the Claude API's web fetch tool, an `"only"` or `"except"` filter has a `tools` list of `tool_reference` objects:

```json
"url_sources": {
  "client_tool_results": {
    "type": "except",
    "tools": [{ "type": "tool_reference", "name": "run_code" }]
  }
}
```

Every name must match a tool defined in the same request's `tools` array, and it has to be the right kind. Under `client_tool_results`, name a client tool such as `run_code`. Under `server_tool_results`, name a server tool, `web_search` or `web_fetch`. If a name doesn't match, for instance `web_search` when the request doesn't include web search, the request fails with an error.